Configuration files for a warehouse robotics dashboard have piled up model name strings written by four different engineers, and nobody can say what kind of name each one is or how Anthropic versions them. A new hire has been asked to clean them up.

Claude model naming and versioning involves three things: model IDs, aliases and pinned snapshots. The Claude Platform page "Model IDs and versioning" explains how they work: https://platform.claude.com/docs/en/about-claude/models/model-ids-and-versions.

The hosting platform matters too, since one model's ID can differ between platforms. For Claude Mythos 5.1, which is available only to verified organizations, the IDs are:

- Claude API, Microsoft Foundry, and Claude Models on Google Cloud (Google managed or Anthropic managed): `claude-mythos-5-1`
- Amazon Bedrock: `anthropic.claude-mythos-5-1`
- Amazon Bedrock (bedrock-runtime): `global.anthropic.claude-mythos-5-1`